**Did a response arrive? Structuring a Python handler for the Claude API**

A useful way to read Python error handling for the Claude API is to ask whether an HTTP response came back. If none did, the network failed and the last clause below runs. If one did, a 404 (such as a bad model ID) and a 429 (back off and retry, spend-cap 429s excepted) get their own branches, and every other non-2xx status lands in `anthropic.APIStatusError`.

```python
try:
    msg = client.messages.create(...)
except anthropic.NotFoundError as e:       # 404
    ...
except anthropic.RateLimitError as e:      # 429
    ...
except anthropic.APIStatusError as e:      # other non-2xx
    print(e.status_code, e.message)
except anthropic.APIConnectionError as e:  # no response
    ...
```